**What is the Claude Tag workspace resource responsible for?**

*From a new Terraform user:* I expected `anthropic_beta_claude_tag_slack_workspace` to own the whole lifecycle, so that destroying it would tear everything down. Is that how it behaves?

*Answer:* No. This resource in Anthropic's Terraform provider manages the settings of a Slack workspace that has already been set up, for instance one connected by an organization owner. If you destroy it, the workspace stays, and so do its settings.

The risky moment is the start rather than the end: the first apply permanently clears stored settings missing from `settings`, which can turn Claude on or off. List what you want to keep, or import the workspace. The underlying Claude Tag API is a beta restricted to Claude Enterprise organizations.